**When the "no rework column" caveat applies**

Printing "no rework column" against an export that does contain one is a false statement about the plant's data. The caveat is reserved for exports lacking that column, where quality is good ÷ (good + scrap) and first-pass yield could not be applied. With a rework column present, quality is good ÷ (good + scrap + rework), which is first-pass yield. Claude for Manufacturing's `daily-production-report` skill has Claude write whichever convention applies as a single line beneath the table each time the report runs.